The `request` method on an `Anthropic::Client` in the Anthropic Ruby SDK sends a call to an undocumented endpoint. Requests made this way retain the client's benefits, such as authentication and retries. The example passes the HTTP method, path, query, headers and body as keyword arguments.

```ruby
anthropic = Anthropic::Client.new
response = anthropic.request(
  method: :post,
  path: '/undocumented/endpoint',
  query: {"dog": "woof"},
  headers: {"useful-header": "interesting-value"},
  body: {"hello": "world"}
)
```